**Three questions for triaging a backlog**

Amara leads a two-person team building a Claude assistant for a veterinary clinic. Feature requests keep arriving, and every planning meeting stalls over how each one should be exposed by their server.

The Model Context Protocol (MCP) has three core server primitives, and a short decision guide sorts most requests among them:

- Does it extend Claude's capabilities? Use tools.
- Does it supply data for the app's UI or context? Use resources.
- Does it offer a predefined workflow to users? Use prompts.

With this guide, letting Claude run a unit conversion points to a tool. Filling a dropdown with pet names points to a resource. A one-click template for visit summaries points to a prompt. These are high-level guidelines meant to help choose an approach, so Amara still weighs the clinic's specific needs for each feature.